# Worked Example: Collecting Every User Through Zoom GraphQL

Suppose an integration needs the full user list from the Zoom GraphQL API, which is in beta. The GraphQL reference in the partner-built Zoom plugin for Claude (anthropics/knowledge-work-plugins) solves this with cursor-based pagination. A cursor is a marker for a position in a list. A query such as `users(first: 100, after: $cursor)` returns `edges`, where each edge can supply a `node` (the record) and a `cursor`, along with `pageInfo`, which holds `hasNextPage` and `endCursor`.

A helper sends each request. The reference states that the API returns HTTP 200 every time and places failures in an `errors` array in the body, and the helper looks there:

```javascript
async function graphqlQuery(query, variables = {}) {
  const response = await fetch('https://api.zoom.us/graphql', {
    method: 'POST',
    headers: {
      'Authorization': `Bearer ${accessToken}`,
      'Content-Type': 'application/json'
    },
    body: JSON.stringify({
      query: query,
      variables: variables
    })
  });
  
  const result = await response.json();
  
  if (result.errors) {
    throw new Error(result.errors[0].message);
  }
  
  return result.data;
}
```

The loop then walks through the pages:

```javascript
async function fetchAllUsers() {
  let allUsers = [];
  let cursor = null;
  let hasNextPage = true;
  
  while (hasNextPage) {
    const result = await graphqlQuery(
      `query($cursor: String) {
        users(first: 100, after: $cursor) {
          edges {
            node { id email firstName lastName }
          }
          pageInfo {
            hasNextPage
            endCursor
          }
        }
      }`,
      { cursor }
    );
    
    allUsers.push(...result.users.edges.map(e => e.node));
    hasNextPage = result.users.pageInfo.hasNextPage;
    cursor = result.users.pageInfo.endCursor;
  }
  
  return allUsers;
}
```

On the first pass `cursor` is `null`, and `hasNextPage` starts as `true` so that the loop body runs at least once. Each pass maps the edges to their nodes and appends them to `allUsers`. The `endCursor` of one page becomes the `after` value of the next request. Once `pageInfo.hasNextPage` comes back false, the loop ends and the function returns the combined list.